`option.WithAPIKey(otherKey)` sends a different key on one call in the Go SDK for Claude API version `2026-10-21`. Python, TypeScript, PHP and Ruby do it by setting the request's `Authorization` header. An `X-Api-Key` override no longer replaces the client's key, and in Python, TypeScript, Go and PHP both keys go out.

```text
Python:     extra_headers={"Authorization": f"Bearer {other_key}"}
TypeScript: headers: { Authorization: `Bearer ${otherKey}` }
PHP:        'extraHeaders' => ['Authorization' => "Bearer {$otherKey}"]
Ruby:       extra_headers: {"authorization" => "Bearer #{other_key}"}
```